**What uses up the five minutes in Claude Code environment setup**

About five minutes is the time that a Claude Code cloud environment's setup script gets for building the environment cache. If new cloud sessions stall during setup, read the script for model weight downloads, large Docker image pulls, and syncs of a full dependency tree. Running them serially makes an overrun more likely, since each waits for the previous one. These are the heavy steps that often carry a setup script past its time budget.